**Q: My manager wants to know what would actually be in the report if we used the Linear-based prompt from Anthropic's Claude Code ROI Measurement Guide. What does it ask Claude to cover?**

The Claude Code ROI report generation prompt, in the anthropics/claude-code-monitoring-guide repository, requests a productivity report in seven numbered parts. It opens with an executive summary with velocity improvements, followed by usage patterns and engagement metrics. Third come Linear issue completion metrics, for which Claude is told to use actual Linear data. The fourth part is a cost analysis with visualizations, and the fifth gives actionable insights based on tool usage patterns. A productivity comparison before and after Claude Code is sixth, and recommendations for optimization close the report.